In the `/ip-legal:invention-intake` skill of Anthropic's ip-legal plugin (claude-for-legal repository), a 🔴 verdict means a red flag. On the § 101 subject-matter eligibility screen, red flags include a pure business method without technical implementation, a mathematical algorithm on its own even when dressed up in pseudocode, and organizing human activity (scheduling, pairing, matching, reviewing) without a technical improvement. The skill also red-flags a claim that reads as "do [known thing] on a computer" with no improvement to the computer itself.